**Planning to cache Usage and Cost Analytics API responses permanently once a month closes. Is there a cutoff day after which that's safe?**

There isn't one. Values from the beta Usage and Cost Analytics API can change later, and no fixed date makes a month's values final. Store each response's `data_refreshed_at` timestamp next to the cached figures, and let your job query past months again when accuracy matters.

Treat one response shape with particular care. When `data` is an empty list and `data_refreshed_at` is `null`, no data is available for any part of the range you requested. Caching that as "zero spend" could be a mistake for a recent range, since data typically refreshes within 4 hours and can take up to 24 hours.